Hana is building a chat app for a museum's curators. She wants her own code to load collection records at moments she chooses, such as when a sidebar opens. She does not want to wait for the AI to decide that the data is worth fetching.

Resources in an MCP (Model Context Protocol) server match that design. A resource is data offered by the server, and it is app-controlled: the application code decides when to fetch it and how to use it. The typical purposes are showing something in the UI or adding context to a conversation. Hana can expose the collection records as resources, fetch them when the sidebar opens, and add a record to the conversation with Claude when her code calls for it.